**`ANTHROPIC_FEDERATION_RULE_ID` and the other federation variables in `ant`**

`ANTHROPIC_FEDERATION_RULE_ID` is one of five environment variables for Anthropic's Workload Identity Federation. The others are `ANTHROPIC_ORGANIZATION_ID`, `ANTHROPIC_SERVICE_ACCOUNT_ID`, `ANTHROPIC_IDENTITY_TOKEN` and `ANTHROPIC_IDENTITY_TOKEN_FILE`. In the `ant` CLI, these outrank the settings for Claude Models on Google Cloud (Anthropic managed), so they need to be unset before `ant` (1.43.0 or later) is used on that platform.

```bash
unset ANTHROPIC_FEDERATION_RULE_ID ANTHROPIC_ORGANIZATION_ID \
  ANTHROPIC_SERVICE_ACCOUNT_ID ANTHROPIC_IDENTITY_TOKEN \
  ANTHROPIC_IDENTITY_TOKEN_FILE
```